The Drafts MCP server is a Model Context Protocol server in the Claude marketplace that lets AI assistants interact with the Drafts app on macOS. Among its tools are seven for retrieving, creating, updating, searching and opening drafts:

```
drafts_get_current
drafts_get_drafts
drafts_get_draft
drafts_create_draft
drafts_update_draft
drafts_search
drafts_open
```

Two of these names differ by a single letter: `drafts_get_draft` is singular and `drafts_get_drafts` is plural.